# How to move openshell-policy to another NVIDIA OpenShell release

This procedure applies to the openshell-policy reference in Anthropic's claude-quickstarts repository on GitHub, found under `managed-agents/self-hosted-sandboxes/openshell-policy/`. The reference holds Claude Managed Agents sandboxes running on NVIDIA OpenShell to a signed limit on network access, and it includes a Python gRPC client generated from OpenShell's protocol definitions.

**Know the starting point.** Three locations matter:

| Path | What it is |
|---|---|
| `third_party/openshell/` | Four protocol definition files, plus `LICENSE` |
| `scripts/gen-proto.sh` | The script that generates the client from those files |
| `src/cmapolicy/_proto/` | The generated Python gRPC client |

As shipped, the four definition files are unmodified copies from OpenShell's `proto` directory at tag `v0.1.2` (<https://github.com/NVIDIA/OpenShell/tree/v0.1.2/proto>). They are covered by the Apache License 2.0, and the `LICENSE` file beside them contains that license.

**Step 1: copy the new tag's files.** Pick the OpenShell release you want to move to. Take the protocol definition files from that release's tag and copy them into `third_party/openshell/`, where the `v0.1.2` copies currently sit.

**Step 2: run the generator again.**

```
scripts/gen-proto.sh
```

The script generates the Python gRPC client in `src/cmapolicy/_proto/` from the files in `third_party/openshell/`. Both steps are needed, and in this order. Copying the files alone leaves the client that was generated from the earlier release in place, and running the script before copying would generate the client from the `v0.1.2` definitions once more.